A startup warning and idle slots that never get work are what an on-demand runner shows when it was given room for more than one session. The cause is the session-bound work order it registered with, the single-use credential that creates one runner tied to one session. In Claude Code self-hosted environments (public beta for Team and Enterprise plans), the `spawn-runner` hook that launches such runners for the orchestrator should therefore start each of them with `--capacity 1`.